An IT lead at a design agency, Noor, assumed that every Claude sign-in expires on her organization's shortened schedule. Then she asked how long a developer's work on a remote render server could stay signed in.

The developer uses Claude Desktop's SSH sessions, which run Claude Code on a remote machine. With a Claude account, two sign-ins can be involved. Desktop can sign Claude Code in on the remote machine for up to 30 days, or for the organization's session length if that is shorter. An SSH session can also run on the separate sign-in of Desktop's Code tab, and that one lasts up to 30 days whatever the organization's session length.

Noor's shorter setting therefore limits the first kind of sign-in but not the second, so an SSH session may stay signed in for up to 30 days.